Sergei has an empty Cargo project and wants Claude for Desktop to launch his program and talk to it over standard input and output. He knows he needs a protocol library, but he is unsure which version to request and which optional parts to switch on.

His program will be a stdio Model Context Protocol (MCP) server, and the MCP SDK for Rust is the `rmcp` crate. The MCP weather tutorial declares it in `Cargo.toml` like this:

```toml
[dependencies]
rmcp = { version = "3.4", features = ["server", "macros", "transport-io"] }
```

The version is `3.4`, and the three features are `server`, `macros` and `transport-io`. They cover server implementation, procedural macros and the stdio transport. Sergei also needs Rust 1.88 or higher, which is the crate's declared minimum, and he must keep `println!()` and `print!()` out of the code because stdout carries the JSON-RPC messages.